**`managed-agents-2026-04-01` and Bedrock memory stores**

`managed-agents-2026-04-01` is the beta header that memory store endpoints take on Claude Managed Agents for Amazon Bedrock. A beta header names the experimental API that a request opts into. This differs from the Claude API, where `/v1/memory_stores` and its sub-resources require `agent-memory-2026-07-22` and return a `400` error if both names are sent on the same request.